From 10,000 users in the first two days to hundreds of thousands by the close of the second week: that is the launch trajectory an Anthropic customer case study records for Windsurf, a coding platform with an AI-native IDE and an AI agent called Cascade. Integrating Claude is what the case study credits with driving those early numbers.